**Four mistaken beliefs about linking cloud accounts to Anthropic**

Linking ties an AWS account, Google Cloud project or Azure subscription to an Anthropic organization by way of the Verification Portal and a setup run in the cloud. These assumptions lead teams astray.

**"Either Google Cloud identifier will do."** The link form takes the project ID and not the project number. After that, a project owner runs the setup, and Anthropic gains read-only access to the project's IAM policy and basic details.

**"On Azure, Anthropic sees configuration only."** The verification setup assigns Anthropic the Reader role on the subscription. That role does view resources and settings, and it also reaches some data, such as logs. Describe it that way to the people who approve the access.

**"My progress follows my login."** Saving starts when you click **I've granted access**, the button to press after the cloud setup has finished. The attempt is kept in that one browser, so another browser or machine will not show it.

**"Every Amazon Bedrock link starts in the portal."** Two goals are exceptions: Enterprise Frontier Safeguards (EFS) and zero data retention (ZDR) on Amazon Bedrock. For both, the link begins from AWS.

| Goal on Amazon Bedrock | How to start |
|---|---|
| EFS | Follow the dedicated EFS procedure |
| ZDR for your end customers | Follow the dedicated end-customer ZDR procedure |
| ZDR for your company's own use | Ask your Anthropic account team |